Settings inherited from a profile or config don't survive a credential swap in v2 of the Python SDK for the Claude API. Take a client whose base URL and headers came from its profile, then derive another with an API key:

```python
key_client = client.with_options(api_key=key)
```

The profile's base URL and headers leave along with the profile, and the new credential's are used. Only a base URL you passed yourself stays. This replacement happens in both `with_options()` and `copy()`, whatever kind the old and new credentials are.